**Letting late `529` retries keep drifting apart in Claude Code**

The gap between retries of a `529` overloaded error stops growing at 32000 milliseconds by default. To let later attempts spread further while the API is at capacity, lift that ceiling, to 300000 at most, with `CLAUDE_CODE_OVERLOADED_RETRY_MAX_DELAY_MS`. Claude Code supports the variable from v2.1.296, but anything over 64000, including this example, needs v2.1.323 or later:

```bash
export CLAUDE_CODE_OVERLOADED_RETRY_MAX_DELAY_MS=120000
```

Requests rejected in fast mode are unaffected, as are sessions where `CLAUDE_CODE_RETRY_WATCHDOG` is set to `1`.